# Troubleshooting: `claude --resume` won't open a running background session

Claude Code can keep a session running as a background session. From v2.1.285, resuming such a conversation with `claude --resume` or `/resume` opens the running session itself. Adding `--bg` to the command line turns the resume into a background dispatch instead.

## It refuses and points to `claude attach` or `claude stop`

Check your version first. Before v2.1.285, Claude Code refused these resumes and told you to run `claude attach <id>`, or to run `claude stop <id>` first.

## It exits with status 1

Nothing was sent to the session. Claude Code prints how to open or stop it and exits when agent view is turned off, or when the command line includes any of these:

- input or output that is piped or redirected
- flags that configure the session, for example `--permission-mode`, `--model`, `--settings`
- flags that read the output, for example `--output-format json`, `--json-schema`
- flags that limit or rewind the run, for example `--max-turns`, `--max-budget-usd`

There are two fixes. To work on a copy of the conversation, add `--fork-session`. To continue the original with your flags applied, which requires agent view to be on, stop it and rerun the command:

```bash
claude stop <id>
claude --resume <session> --max-turns 5
```

## The message says `Your prompt was not sent to it`

Two situations cause this from the shell. Either your prompt begins with `/` or `!`, or the session is waiting for you to answer a question, which blocks any prompt. Claude Code leaves the session unopened in both, and the message states which reason applies.